**Do latency incentives work the same on every Claude model?**

Not necessarily. Steering Claude with cues about time, whether a sentence saying time matters or a budget displayed next to elapsed seconds, was still a newly emerging technique as of September 18, 2026. Testing on Claude Opus 5 and the models before it was incomplete at that date, and developers moving to another model should expect the results to vary. The Claude Cookbook's Python notebook "Multi-agent teams under latency pressure and budgets" runs `claude-fable-5-1` unless told otherwise, and the setting that overrides it is the `COOKBOOK_MODEL` environment variable.